The leak response for an MCP tunnel in Claude Enterprise has three parts: revoke the token, check the tunnel's certificates and tokens, and deploy new connect tokens. The third part applies only when the exposed credential is a connect token. Use this response when a connect token or a setup token turns up where others can read it, or when you suspect that someone copied one. Its steps cover one kind of exposed token.